A team tuning Claude API latency under a cost limit has to charge some options against that limit. What gets charged is the extra cost an option adds to each task. Two such options involve going up: raising the effort level, which lets the model spend more tokens on thinking, text and tool calls, and selecting a larger Claude model. Neither is free, so each one's per-task increase has to be weighed against the limit.